At most 300 epochs, batches of 128, and early stopping turned on with `early_stopping_patience=10`: these are the training settings for a joint RNA and ATAC model with `n_latent=20`, `n_layers_encoder=2` and `n_layers_decoder=2`. A plot of the `'elbo_train'` history serves as the check afterward. Anthropic's bio-research plugin gives these values in its scvi-tools skill for MultiVI, instantiated as `scvi.model.MULTIVI`.

```python
model = scvi.model.MULTIVI(mdata, n_latent=20, n_layers_encoder=2, n_layers_decoder=2)
model.train(max_epochs=300, early_stopping=True,
            early_stopping_patience=10, batch_size=128)
model.history['elbo_train'].plot()
```